**If the new `axt-verify` gives me trouble, I can downgrade and point the old binary at the same state file, can't I?**

No, not once the newer release has saved that file. `axt-verify`, Anthropic's verifier for the Access Transparency transparency log (beta), keeps its checkpoint and progress in the `--state` file. An earlier release given a file saved by a newer one reports every event that was waiting for a checkpoint as a verification failure.

Prepare for rollback before the newer release's first run by making a copy:

```bash
cp /var/lib/axt-verify/25f6429a-3293-49bf-afed-cb312911554b.state \
   /var/lib/axt-verify/25f6429a-3293-49bf-afed-cb312911554b.state.bak
```

Should you return to the earlier release, pass that copy as its `--state` file.